"Surely a manager-and-helpers design beats plain routing," argues an architect at a freight-quoting startup, whose code agent runs on Claude Opus 5.5. The plain alternative is to set effort per task, sending a share of tasks to `low` and the rest to `medium`.

Anthropic's October 2026 benchmark of 134 coding tasks on Claude Managed Agents did not support the claim. Mixing `low` and `medium` gives a straight line between those two results. At their own cost, configurations with Claude Opus 5.5 orchestrating Claude Haiku 5.5 subagents passed 1.1 percentage points more than that line with no added prompt (interval 1.2 fewer to 3.3 more) and 0.5 more with a delegation prompt (2.3 fewer to 3.2 more). Both intervals span zero, so subagents landed neither above nor below the line. The mix itself is a calculation and was never run.